**There's a mistake in the details on last month's Claude Max invoice, which I've already paid. I assume support can fix it and send a corrected copy?**

Unfortunately, no. For Claude Pro, Max, and Ultra subscriptions purchased on the web, a paid invoice is finalized, and there is no way to edit the information on it. Anthropic's internal teams also cannot reissue paid invoices or modify information on previous invoices, so contacting support won't produce a corrected version. What you can change is the billing information on your subscription: go to Settings > Billing, click "Update" next to your default payment method, enter the correct details, and click "Update" to save.